Mei's script draws a timeline of how long each set of temporary cloud keys stayed valid for her team's coding sessions. It crashes on a few records that have no end time.

Those records come from the Compliance API feed, `GET /v1/compliance/activities`. On a `ccr_agent_proxy_anthropic_oidc_token_exchanged` activity, which logs the Claude Code agent proxy swapping an identity token for short-lived cloud credentials, `credentials_expire_at` is an optional date-time giving the moment the exchanged credentials expire. It is unset when the cloud provider returned no lifetime. In that case the credentials were used for the single triggering request and were not cached.

Mei's Python code should treat the gap as its own category:

```python
expires = event.get("credentials_expire_at")
label = expires if expires else "single request, not cached"
```